Priya is halfway through her second year of law school and wants a study assistant that fits her own courses and habits. Her laptop holds a folder of last year's outlines, two graded essays and a few old exams, and she is unsure where to begin.

The starting point in the law-student plugin, part of Anthropic's claude-for-legal GitHub repository, is the cold-start-interview skill. It is an about-you interview combined with a materials intake. The interview asks about her classes, her bar jurisdiction and her learning style, which is either drill-me or explain-to-me. The intake gathers past outlines, graded essays, old exams, MBE sets, syllabi and papers. Her answers become a practice profile, a plain-text file that the plugin's commands read. She begins with:

```
/law-student:cold-start-interview
```